Sizing, in Claude API cost optimization, means putting a magnitude on every lever that the token profile shows to be applicable. A lever is a way to reduce spend, such as caching, batching or input hygiene. Sizing is done before any code is touched, and its purpose is to put the shortlist in order. One presentation rule goes with it: an estimate must never look the same as a measurement in the report.